Seeing how an old self-hosted Claude Managed Agents release handles the database during a Kubernetes redeploy depends on timing, because the log vanishes when a migration fails. Fetch it from another terminal during Helm's wait on the server chart, and rerun that `helm upgrade` if it is already gone. Check the number following `binary:` and fetch again until it is the old release's. With `$server` set to the server Deployment's name, this reads the migration job's log:

```bash
kubectl -n cma-server logs job/$server-migrate
```